**Building a paginated Skills browser. What page sizes and ordering should I design for?**

Without a beta header, list endpoints in the Claude Skills API return `{ data, next_page }`. The `limit` parameter accepts 1 to 1,000 and defaults to 20. A Skill's versions come back newest first.

If any of your requests send `anthropic-beta: skills-2025-10-02`, expect the beta shape: `{ data, has_more, next_page }`, with versions listed oldest first. Build against one shape, because page cursors from one are not valid on the other. A `next_page` value obtained with the header can't continue a listing made without it, and the reverse fails as well.